**I'm an Organization Owner in Claude for Government, and my director keeps asking which teams' people are using which models and roughly what it costs. Is there a screen for that, and can I get it into a spreadsheet? Also, will my users notice anything different?**

Open the Breakdown tab. It shows Organization Owners in Claude for Government their usage and estimated spend, split by member, by product, and by model. The figures can be downloaded as a CSV file, which covers the spreadsheet request. The splits offered are those three, so the view for people is per member. Your users will not notice a difference: according to Anthropic's Claude changelog of Dec 17, 2026, nothing changes for members. The Breakdown tab is in beta.